`redirect::Policy::none()` turns off redirects on the `reqwest` HTTP client used for OAuth token requests. It belongs in Rust code that fetches access tokens with the `oauth2` crate for the `credentials()` method of `ClientBuilder` in the Anthropic Rust SDK (beta). The setting keeps the client secret from being forwarded to a different address.

```rust
use oauth2::reqwest::{self, redirect};

let http = reqwest::Client::builder()
    .redirect(redirect::Policy::none())
    .build()?;
```